**How the MCP specification separates tools, resources and prompts**

The MCP specification distinguishes tools, resources and prompts by who decides to use each one. In Claude Code, Claude calls tools, a person attaches resources (data such as a document), and a person sends prompts (saved messages). Tools therefore cover what Claude does and looks up, and the other two cover what a person hands to Claude. One exception applies: Claude Code has built-in tools for listing and reading resources, so Claude can also find and read a resource without anyone attaching it.